To turn a client interview into something a clinic student can analyze, the write-up opens with a Bottom line and then gives the Client's situation in the client's words, ahead of any legal categorization. Legal issues identified follows, with primary issues and cross-practice-area flags, then Key facts in a table with fact, source and documentation columns. Conflict check, Triage, Deadlines to log, Jurisdictional notes and Supervision flags come next. Verification prompts for the student and What this summary does NOT do close it. This layout is the output template of `/legal-clinic:client-intake` in Anthropic's claude-for-legal legal-clinic plugin.